A UX designer sketching an interactive system diagram is unsure which widget suits each choice a viewer makes. The code map template in the playground skill of Anthropic's Playground plugin (claude-plugins-official repository) pairs every decision with a control. Choosing a system view uses preset buttons, such as Full System, Chat Flow, Data Flow and Agent System. Visible layers are checkboxes, for example Client, Server, SDK, Data and External. Connection types are checkboxes with color indicators, such as Data Flow (blue), Tool Calls (green) and Events (red). Feedback on a component comes through a click-to-comment modal that opens with a textarea. Zoom level uses +/−/reset buttons, which scale the SVG so the viewer can see detail.